Henrik builds software for an engineering office that sends Claude large wiring diagrams and dense charts. The questions often hinge on a tiny label in one corner. So far he has been cutting images into pieces himself and enlarging the part that he guesses will matter.

A Claude Cookbook recipe hands that job to Claude. "Giving Claude a zoom tool for reading fine image detail", dated November 2025, gives Claude a tool that crops a region of an image and magnifies it. The purpose is detailed analysis of charts, documents, and diagrams, which matches Henrik's material. With cropping and magnifying available as a tool, he no longer has to prepare enlarged pieces in advance. The recipe is listed under Multimodal and Tools at platform.claude.com/cookbook.